Stripping `thinking` and `redacted_thinking` blocks has one benefit and one cost when a Claude Messages API message thread (beta; a short-lived server-side conversation) is recreated with changed `system` or `tools`. The benefit is that the new create request avoids the 400 it can otherwise return on Claude Fable 5.2, Claude Mythos 5.2, Claude Fable 5.1, Claude Mythos 5.1, Claude Opus 5.6, Claude Opus 5.5, Claude Sonnet 5.6, Claude Sonnet 5.5 and Claude Haiku 5.5. The cost is that the model answers without that earlier reasoning. The removal has to cover every such block in the conversation being sent.